**Compaction and `max_tokens` on Claude Opus 5.6**

Compaction, currently in beta, has the model write a summary, and those summaries run longer on Claude Opus 5.6 than on Claude Opus 5.5. The extra length interacts with `max_tokens` (named `maxTokens` in Java and PHP, `MaxTokens` in C# and Go): set it low, and the summary may be cut short or absent altogether. Choose a value that gives the summary enough space.